Important context or details on a website do not always make it into a synthesized answer. When Claude responds using web search results, its synthesis may omit material that the original pages contain. To catch what was left out, Anthropic recommends that users review the sources Claude cites, which are the websites that the response refers to.